Secrets in a Docker Compose deployment of a Claude Platform MCP tunnel (research preview) sit in known places. The tunnel token is in the shell environment after the manual flow, or in `data/tunnel-token` after the programmatic flow, while certificates and private keys are under `data/`. The secret-free `docker-compose.yaml` and `config/` may be kept for a later re-provisioning or deleted. At teardown, the stored files are cleared with this command:

```bash
sudo rm -rf data
```